**Handling values an API may leave out**

When a user record lacks a value, a tool can either omit the field or fill in a default. The `example_search_users` handler in the mcp-builder Node/TypeScript guide (anthropics/skills, v1 of `@modelcontextprotocol/sdk`) does one of each. A missing team leaves no `team` key in the output object, whereas a missing active status becomes `true`. The omission comes from spreading either `{ team: user.team }` or an empty object, a conditional spread, and the default comes from the `??` operator.

```typescript
...(user.team ? { team: user.team } : {}),
active: user.active ?? true
```